**Python SDK 1.5.0, TypeScript SDK 0.125.0, Go SDK 1.72.0**

These three releases are the earliest in which an SDK worker inside a self-hosted Claude Managed Agents sandbox (beta) can run on the work item's secret alone. The secret is the credential Anthropic issues for one session, and "alone" means the sandbox holds no environment key. A worker built on an earlier SDK release does not manage this: it exits with an error and runs no tool calls. Later versions of each SDK also qualify.